One exception exists for zero data retention (ZDR) and none for HIPAA: that is how eligibility works across Claude Managed Agents, which is in beta. Only self-hosted Managed Agents under Legacy ZDR escapes the "not eligible" ZDR status, while HIPAA ineligibility reaches every sub-feature. This includes vaults, the per-end-user collections of credentials that a session receives through `vault_ids`. Storing credentials in a vault therefore carries the same two limits as the rest of Managed Agents.